**Routing Kubernetes sandboxes through the egress gateway**

To make the sandboxes of a self-hosted Claude Managed Agents deployment on Kubernetes use the egress gateway (the proxy that puts real secrets into their requests), gather four things. You need the unused IPv4 address that you picked from the cluster's Service range, the names of the server's two Services, and the cluster's API endpoint, for example `203.0.113.10/32`. A new install names those Services `cma-server` and `cma-server-egress`, which `kubectl -n cma-server get svc` confirms.

In `cma-values.yaml`, these become `serviceIP`, `serverService`, `serverEgressService` and `apiServerCIDRs` under `egress.gateway`. Switch `egress.mode` to `gateway`, and retain every other existing `egress` value.